"Dana used None skills this week," reads the digest that a book publisher's Python script emails to editors. The line looked fine until the developer narrowed the report to a single project.

The script reads user activity from the Claude Enterprise Analytics API. Inside a per-product metric object, an individual field can be `null`, which means that the value is not available. That differs from a zero count. When user activity is filtered by project, `distinct_skills_used_count` in `chat_metrics` is `null`, so the response does not say how many skills Dana used. Printing 0 would be just as misleading as printing `None`.

The digest should drop the sentence or label the value as unavailable:

```python
skills = record["chat_metrics"]["distinct_skills_used_count"]
label = "not available" if skills is None else str(skills)
```

The Claude Enterprise Analytics API reference shows which other fields can be `null`.